A ferry company runs a chat assistant on Claude. On Monday it tells a passenger that dogs ride on the open deck, and on Thursday it gives someone else a vaguer answer. The prompt never included the company's pet policy.

Retrieval fits this problem. For tasks that need consistent context, such as chatbots and knowledge bases, it grounds Claude's responses in a fixed information set, so every conversation works from the same material. The developer places the company's articles in the prompt and tells Claude to consult them first:

```text
You're our Passenger Support AI that draws on knowledge base data. Here are entries from your knowledge base:

<kb>
  <entry>
    <id>1</id>
    <title>Travel with pets</title>
    <content>Dogs ride on the open deck, on a leash.</content>
  </entry>
</kb>

When helping users, always check the knowledge base first.
```